**Controlling who can use Claude Code cloud sessions or Remote Control**

An Enterprise Owner who wants to decide by role who gets Claude Code cloud sessions, and separately who gets Remote Control, can do so through custom roles. When either feature is switched on in admin settings, a confirmation step appears and shows which custom roles hold the matching permission. Both the role permissions and the confirmation came with Claude Code version 2.1.310.